The alts-brief skill in Anthropic's Claude for Financial Advisors plugin instructs Claude to look first in the connected portfolio platform (Orion Connect, Addepar or Envestnet) for the household's target allocation to alternatives, as set by an investment policy statement (IPS) or model. When the platform exposes target allocations or IPS bands, Claude is to use them and cite the platform. Some platforms hold targets without surfacing them, so if nothing comes back, Claude asks the advisor for the target or accepts a pasted IPS. The brief must state which of these the number came from.